# How to attribute Claude Enterprise spending to teams with project tags

Project tags classify a Claude Enterprise organization's usage and cost. Two beta capabilities released on December 10, 2026 let a script manage the tags and then report on them. This walkthrough imagines a company that wants cost per department.

**1. Choose the Admin API key.** If the job spans several organizations under one parent, create the key at admin.claude.com. That option came with Centralized Management, which left beta on December 8, 2026. It requires an enrolled parent organization that includes a Claude Enterprise organization.

**2. List the tag keys.** The Admin API for project tags (beta) lists your tag keys. Find the one that your organization uses for departments.

**3. Add missing values.** When a new department forms, add its name to that tag key's list of values through the same API.

**4. Tag the projects.** Set the tags on claude.ai projects from your own systems, such as the directory that records which department owns each project.

**5. Pull the report.** The Usage and Cost Analytics API breaks down usage and cost by claude.ai project and by project tag. This breakdown launched in beta for Claude Enterprise organizations with access to project tags, so confirm that access first.

**A related task.** The Admin API can also read and replace an IP allowlist, a beta capability added December 9, 2026 for both Claude Console and Claude Enterprise (claude.ai) organizations. It has its own credentials, beta header, and limits, so check them separately. Security center left beta for Claude Enterprise organizations on that same date.